**Decision review: why Skillfully chose Claude for its job simulations**

Skillfully, a recruiting company that builds AI-powered job simulations, evaluated several AI solutions before selecting Claude. Anthropic's case study on the company gives two reasons for the choice.

*Reason one: no fine-tuning for each simulation.* Fine-tuning is additional training that adapts a model to a specific task. The other solutions Skillfully considered required extensive fine-tuning for every new simulation. According to the case study, which does not name a model version, Claude delivered superior performance immediately. With Claude, Skillfully generates a large volume of simulations each week without complex model fine-tuning.

This suited the infrastructure Skillfully had built, which it calls "Lego LLM." Lego LLM combines multiple AI models acting in concert to create a seamless simulated experience without additional model training. CEO Brett Waikart described the requirement behind it: "Employers need a solution that's flexible enough to meet the unique skill requirements of any given role, but also one that's fast and easy to deploy." He added, "With Claude and Lego LLM, we can create just about anything our employers ask for—it's just like building with Legos."

*Reason two: a shared corporate form and outlook.* Skillfully is a public benefit corporation dedicated to creating a more meritocratic job market, and Anthropic is also a public benefit corporation. Waikart said this is "not a small thing," and summarized the match as follows: "We focus on human-centric hiring, they focus on human-centric AI."